**`file_path` separators on Windows in PreToolUse hooks**

On Windows, `tool_input.file_path` reaches a Claude Code `PreToolUse` hook with backslash separators. This holds even when the hook runs under Git Bash, where `$PWD` looks like `/c/project`. A `Write` call delivers:

```json
{
  "hook_event_name": "PreToolUse",
  "tool_name": "Write",
  "tool_input": {
    "file_path": "C:\\project\\src\\index.ts",
    "content": "..."
  },
  ...
}
```

A forward-slash comparison, such as a `/src/` check, never matches a backslash path. The tool call then proceeds as if the hook had nothing to block.